Missing preview text, link and image problems, and subject line length are the kinds of issue that a pre-send check can catch in a draft email campaign. Claude users can run such a check against email best practices, and it flags what it finds without altering anything. The feature belongs to the Campaign Monitor plugin in the Claude marketplace, whose listing describes it under "Check before you send".